A cost accountant at an electronics assembler remembers a comparison sheet in which someone copied a price from a PDF with two digits swapped. She asks how the numbers in the plant's next supplier comparison will be produced, and who will see them.

Step 12 of the supplier-quote-request skill in the Claude for Manufacturing plugin is titled "Compare, in code". Every figure in the comparison is computed by code over the supplier bid records and printed from the result, with a figures block as described in `shared/computed-figures.md`. No price is retyped from a PDF into the table.

The comparison is also internal. The skill uses SENDABLE blocks to mark email drafts for the buyer to send to suppliers, and the comparison never goes inside any of them.